**Decision guide: does the MegaScenes Image Generator plugin fit the request?**

Three questions help in judging whether Image Generator, a plugin from MegaScenes in the Claude plugin marketplace, suits a given task.

**1. Is the goal a modular geometric pattern tile?**

That is the case the plugin is written for. It includes a component named `shape-composition-megascenes`, whose description begins, "Use when the person wants a modular geometric pattern tile". When that condition is met, the component tells Claude to assemble explicit shapes, repetitions, layout and palette with MegaScenes and then give the person the tile's file link. A request for a repeating arrangement of geometric shapes in a chosen palette matches this description.

**2. Does the task call for a generative media model?**

If it does, the plugin's method differs from what is wanted. According to its marketplace listing, Image Generator composes pattern tiles without a generative media model. Despite the broad name, the listing describes the work as shape illustration, in which a tile is built from explicitly specified elements.

**3. Does it matter whether the developer's identity has been checked?**

Image Generator appears in the Verified developer tier. In the marketplace, a Verified plugin is one that comes from a developer whose identity Anthropic has verified.

**Reading the answers**

The plugin matches a task that asks for a geometric pattern tile, is served by composition from explicit shapes with no generative media model involved, and ends with a file link handed to the person who asked.